Rock collectors describe their finds in a cataloging app, mixing everyday phrases with obscure mineral names and misspelled quarry labels. The developer considers building a lookup that swaps unusual names for common words before Claude sees them, on the theory that a model can only accept words it has met.

How tokens work addresses that worry. A token is the smallest unit of a language model: a word, subword, character, or even a byte. Size involves a trade-off. Larger tokens improve data efficiency during inference (running the model) and pretraining (its initial training on a large unlabeled text corpus), so they are used when possible. Smaller tokens are what allow a model to handle uncommon or never-before-seen words. A rare mineral name can thus be encoded from smaller units. To see how many tokens an entry takes, the developer uses token counting with the intended Claude model.